There is one way for Claude to see a secret that an organization stored for an outside service: the service repeats it in a response, and Claude reads the service's responses. Claude Tag itself doesn't give Claude the secret. Listing or reading credentials doesn't reveal it either, since no response of the beta Claude Tag API holds it. This is how Claude Tag Bundle credentials behave for the Claude Enterprise organizations that can use the API.